# Troubleshooting: web search blocks in a beta Messages request

These entries apply to the Claude API's beta Messages endpoint (`POST /v1/messages`) when `messages` contains web search content blocks.

**Code that loops over `content` breaks on some `web_search_tool_result` blocks.** The field has two shapes. One is an array of `web_search_result` items; the other is a single error object. Check which one is present before iterating.

```json
{
  "type": "web_search_tool_result",
  "tool_use_id": "srvtoolu_abc123",
  "content": {"type": "web_search_tool_result_error", "error_code": "max_uses_exceeded"}
}
```

**An error handler lacks cases.** The error object's `type` is `web_search_tool_result_error`, and its `error_code` takes one of six values:

- `invalid_tool_input`
- `unavailable`
- `max_uses_exceeded`
- `too_many_requests`
- `query_too_long`
- `request_too_large`

**A stored result item is incomplete.** Each `web_search_result` needs `encrypted_content`, `title` and `url`. Only `page_age` is optional, so code that trims items down to a title and link has dropped a required field.

**An ID was rewritten and lost its prefix.** The result's `tool_use_id` must match `^srvtoolu_[a-zA-Z0-9_]+$`. The `id` of a `server_tool_use` block follows the same pattern, which allows no hyphens.

**The `name` on a `server_tool_use` block is not an accepted value.** This block has an `id`, an `input` map and a `name`, plus optional `cache_control` and `caller`. The name is limited to `advisor`, `web_search`, `web_fetch`, `code_execution`, `bash_code_execution`, `text_editor_code_execution`, `tool_search_tool_regex` or `tool_search_tool_bm25`. For a search, the value is `web_search`.